Taking one member out of a Zoom Phone monitoring group is one API endpoint, and removing all of its monitors or monitored members is another. No separate granular OAuth scope distinguishes the two. As recorded in `granular-scopes.md`, the scopes reference of the Zoom plugin for Claude (anthropics/knowledge-work-plugins), both removals map to the same scope, in either its `:admin` or its `:master` form:

```
phone:delete:monitoring_group_member:admin
phone:delete:monitoring_group_member:master
```